**Timeline: web search, Research and Google Workspace in the Claude apps**

**Earlier in 2025.** Anthropic introduced its vision of Claude as a collaborative partner that delivers hours of work in minutes. The company later presented its April launch as part of this vision, saying it was continuing to expand both the context available to Claude and the kinds of outputs users can generate with it.

**March 2025.** Claude's web search launched in the United States.

**April 15, 2025.** In the post "Claude takes research to new places," Anthropic announced two capabilities: Research, and a Google Workspace integration linking email, calendar and documents to Claude. Research opened in early beta on the Max, Team and Enterprise plans in three countries, namely the United States, Japan and Brazil, and users activated it with the Research toggle in chat. The same post reported that web search was now available in Brazil and Japan and was automatically enabled for paid plans in these regions. Organizations on Claude for Work needed an administrator to enable web search in settings.

**The weeks after April 15, 2025, as planned at the time.** Anthropic called the launch the beginning of updates to make Claude a better collaborator. It said that in the coming weeks it would broaden the range of content sources available and extend Claude's ability to do research in more depth.

**October 30, 2026.** An editor's note on the April 2025 post uses this date as a dividing line for plan names. Mentions of Max in the post from before that date include what are now the Max and Ultra plans.